**Code review: console tracing for a PHP script that calls Claude**

The pull request adds OpenTelemetry tracing to a script built on the Anthropic PHP SDK. Its goals are to print spans (timed operation records) to the console, include content in them, and label the call with a conversation ID. After review, the code reads:

```php
use Anthropic\Client;
use OpenTelemetry\SDK\Trace\SpanExporter\ConsoleSpanExporterFactory;
use OpenTelemetry\SDK\Trace\SpanProcessor\SimpleSpanProcessor;
use OpenTelemetry\SDK\Trace\TracerProvider;

$tracerProvider = new TracerProvider(
    new SimpleSpanProcessor((new ConsoleSpanExporterFactory())->create()),
);

$client = new Client(
    openTelemetry: ['tracerProvider' => $tracerProvider, 'traces' => ['contentMode' => 'content']],
);

$message = $client->messages->create(
    maxTokens: 1024,
    messages: [['role' => 'user', 'content' => 'Hello, Claude']],
    model: 'claude-opus-5-6',
    requestOptions: ['openTelemetry' => ['conversationId' => 'conv_42']],
);
```

**Provider construction: approved.** The exporter from `ConsoleSpanExporterFactory`'s `create()` goes into a `SimpleSpanProcessor`, and that goes into `TracerProvider`. Each span is then printed to the console.

**Choosing the provider: approved.** Supplying `tracerProvider` in the constructor's `openTelemetry` array tells this client exactly which provider to use.

**Content recording: fixed.** The first draft placed `contentMode` at the top level of the `openTelemetry` array. It belongs one level down, as `'traces' => ['contentMode' => 'content']`.

**Conversation ID: fixed.** The draft passed the ID as a direct argument of `messages->create`. To tag one call, such as this request to `claude-opus-5-6`, nest `conversationId` under `openTelemetry` inside `requestOptions`, as the final version does with `conv_42`.